# Scenario: the first page of a new eval, before any run exists

A team is starting an eval for a support-ticket classifier with the `claude-api` skill's workflow. Forty candidate inputs have been gathered and nothing has been run. The user needs to look the inputs over, so the first page to build is an inputs review page.

**Where it goes.** The flow directory, the folder that will hold this eval's files, may not exist at this stage. When the inputs review comes first, create the directory. Put one self-contained static file in it, for example `inputs-review.html`, with the script that generates it alongside. The name `report.html` is off limits, because that file is the report builder's deliverable.

**What opens the page.** A custom page identifies itself at the top: flow, cases x reps, grader and model, plus the build time and one plain sentence on what is shown. Of flow, cases x reps, grader and model, only those that exist yet are listed. If the team has not chosen a grader or model, the header omits them. A page that shows a score also states what the score measures and which direction is better, though this page has no scores yet.

**What fills the page.** All forty inputs appear, each complete and each with its id and tags. A sample of ten would not do, nor would shortened text.

**What the user is asked.** The page prints the question to be answered and the way to answer it. For this team it might read:

> Which of these tickets should be changed or dropped? Answer in chat, by case id.

The user's reply then arrives in the conversation, naming cases by the ids shown on the page.